**Local device fault or service path problem**

When an outage or performance alert fires, responders need to know whether the cause is a local device failure or an issue on the Zoom/service-zone path. Running Zoom's Probe SDK diagnostics from the geographies that are affected helps separate the two, and the network and protocol-specific findings determine where the response is routed. The partner-built Zoom plugin in `anthropics/knowledge-work-plugins` records this as the "Incident Response Validation" scenario of its `probe-sdk` skill.